Any claude.ai project that had spend within the last 30 days, whether classic or in the new projects experience, can have its ID looked up from a file in claude.ai. A person whose role allows viewing spend by project picks a period of up to the last 30 days, groups by project, and reads the **Project ID** column for use with the beta project tag endpoints. The file comes from **Export CSV** on the spend by project or tag page under **Organization settings**.